**Is `open(path)` fine in a handler for Claude's text editor tool?**

*Python, Claude API, `text_editor_20250728`.*

No. The `path` input is untrusted model output, so never call `open()`, `writeFile` or `unlink` on the raw value. Confine every file operation to one fixed project root.

Before executing any command, resolve the path to its canonical form with your language's built-in path utilities and confirm that it stays inside the root. Reject escapes through `..`, symlinks, absolute paths outside the root, or URL-encoded traversal such as `%2e%2e%2f`.

```python
from pathlib import Path
from urllib.parse import unquote

root = Path("/srv/project").resolve()

def safe_path(raw):
    path = (root / unquote(raw)).resolve()
    if not path.is_relative_to(root):
        raise ValueError("path escapes the project root")
    return path
```

Perform the file operation on the checked path.